During company-account sign-in to an LLM gateway, Claude Code asks the identity provider for `openid profile email offline_access` by default. Once an administrator has Claude Code send an access token by setting `bearerTokenType` to `"access_token"`, the list has to be written out as one space-separated string in `scopes`. In that mode Claude Code also adds `offline_access` to the list, and setting the Boolean `appendOfflineAccess` to `false` instead of its default `true` stops this. Both fields live in the managed `inferenceIdpOidc` object, supported from Claude Code v2.1.347.